# Troubleshooting: tool errors and logging in the Anthropic Python SDK

This entry covers Python functions defined as tools with `@beta_tool` in the Anthropic Python SDK, and two opposite surprises about what gets logged when they fail.

## Symptom: routine bad input keeps appearing in the logs

**Cause.** The tool raises a built-in exception for a failure it anticipated:

```python
if not is_valid_url(url):
    raise ValueError(f"Invalid URL: {url}")
```

The SDK handles any plain exception from a tool in two ways at once. It logs the exception, and it sends the exception's `repr()` to the model as a text error. The model therefore reads Python's representation of the exception object, class name included.

**Fix.** Raise `ToolError`, the SDK's class for deliberate error responses. A short string is enough for a failed validation check:

```python
from anthropic import beta_tool
from anthropic.lib.tools import ToolError

@beta_tool
def take_screenshot(url: str) -> str:
    """Take a screenshot of a URL."""
    if not is_valid_url(url):
        raise ToolError(f"Invalid URL: {url}")
    return capture(url).data
```

The helpers `is_valid_url` and `capture` are application code. With this change the rejected URL is still reported to the model, and the log entry disappears.

## Symptom: a tool reported an error, but nothing was logged

**Cause.** The tool raised `ToolError`. This is expected behavior: the SDK treats a `ToolError` as an error response that the tool's author intended, and for that reason does not log it.

**Fix.** None is needed if the failure was anticipated. If you want a record of these cases, write one in the tool's own code before the `raise` statement.

## Summary

| Raised from the tool | Sent to the model | Logged |
|---|---|---|
| Plain exception | Its `repr()`, as text | Yes |
| `ToolError` | The error you supplied | No |